**I turned off Claude Code's built-in subagents for my SDK project, and now some calls fail with `subagent_type is required`. I thought only Explore and Plan went away?**

`CLAUDE_AGENT_SDK_DISABLE_BUILTIN_AGENTS=1` disables every built-in subagent type, and Explore and Plan are only two of them. It also removes `general-purpose`, the subagent that Claude Code runs when an Agent tool call leaves out `subagent_type`. With that fallback gone, a call that omits the field fails with the error you saw.

The variable is useful for SDK users who want a blank slate, and it applies only in non-interactive mode, meaning the `-p` flag. To avoid the failure, Agent tool calls need to include `subagent_type`, or you can unset the variable to keep the built-in types.